**How does one file serve both HTTP and stdio in the MCP TypeScript SDK v2?**

The example in Anthropic's mcp-builder skill branches on the `TRANSPORT` environment variable and gives the same factory function, `createServer`, to either transport. In HTTP mode it builds a handler with `createMcpHandler`, adapts it with `toNodeHandler`, and mounts it at `/mcp` on an app from `createMcpExpressApp()`, which provides `express.json()` plus Host/Origin checks for localhost. It listens on 127.0.0.1 at `PORT`, or 3000 if that is unset. Otherwise it calls `serveStdio` and logs its startup message with `console.error`.

```typescript
if (process.env.TRANSPORT === "http") {
  const handler = createMcpHandler(createServer);
  const app = createMcpExpressApp();
  const nodeHandler = toNodeHandler(handler);
  app.all("/mcp", (req, res) => void nodeHandler(req, res, req.body));

  const port = Number(process.env.PORT ?? 3000);
  app.listen(port, "127.0.0.1", () => {
    console.error(`example-mcp-server listening on http://127.0.0.1:${port}/mcp`);
  });
} else {
  serveStdio(createServer);
  console.error("example-mcp-server running on stdio");
}
```